A coding agent for a mobile game studio should search the repository, read related files and run tests before proposing a patch. Running on Claude Sonnet 5 at `low` effort, it often makes one tool call and stops. The developer is about to rewrite the whole prompt.

One setting deserves a test first: the effort parameter, which trades intelligence against token spend. On Claude Sonnet 5, effort also influences how much the model uses its tools. In coding and in agentic search, `high` and `xhigh` show substantially more tool usage. The default is `high`, and `xhigh` is recommended for the hardest coding and agentic work, so moving the agent to either level is the direct fix. At those levels, `max_tokens` needs headroom for thinking and tool calls; otherwise the answer can be cut off with `stop_reason: "max_tokens"`.